A plant controller wants to know which date marks a quote request as officially out to suppliers. The drafts were produced on one day, but the buyer may have mailed them later.

The Claude for Manufacturing plugin's supplier-quote-request skill does not count the drafting date. It records an email as sent only when the buyer says so, since the buyer does all the sending and the skill never does. A statement such as "sent to Example Plating and Example Finishing this morning" is what triggers the record, and the skill stores both the date the buyer gave and the buyer's words.

The first date reported this way becomes `rfq_issued_at`, the issue date of the request for quote, and it closes the handoff segment of what the plugin calls Chain 5. Until the buyer reports a send, the supplier's email stays a draft.